**Claude's memory within a single chat**

Memory within a single chat is available to all Claude users: Claude remembers context from earlier in the same conversation. A person can therefore refer back to information they already gave instead of repeating it. Phrases like "As mentioned earlier" let a new message build on previous parts of the conversation. This covers the current chat only. Searching previous conversations and building context across them are separate capabilities for paid plans (Pro, Max, Ultra, Team and Enterprise).